Analysts at a consultancy on a Team plan ask their Primary Owner why Claude can't operate apps or read folders on their Macs. He looks for a switch specific to Claude Duet and finds none.

Apps and folders in Claude Duet for Mac follow the organization's Computer use setting for Claude Desktop, which is off by default. An Owner or Primary Owner turns it on in Organization settings > Capabilities > Claude Desktop > Computer use. If it's already on for Claude Desktop, it's on for Claude Duet too.

Members with a custom role also need the Computer use permission. Enabling the setting doesn't activate anything on a member's Mac, because each member still chooses whether to use it, in Settings > This Mac. Computer use is in beta.